When an English-speaking user talks with a French speaker through Claude on one phone, French appears at the top of the screen and English appears underneath. The rule is the same for any pair: the upper position goes to the other person's language and the lower one to the user's. This is the screen layout of live translation, a beta that Pro, Max, and Ultra plans can use in Claude for Android and Claude for iOS (iPhone only).